**Q: What is HCLTech's Anthropic Center of Excellence supposed to do for client organizations?**

Anthropic's October 21, 2026 announcement named three jobs for the Center of Excellence, which HCLTech was setting up alongside a dedicated Anthropic Business Unit. The Center would train client workforces. It would help engineering teams adopt AI-native practices. It would also build the organizational controls for running agents safely at scale. Anthropic stated these as plans, in the same announcement in which HCLTech became a Global Premier Partner in the Claude Partner Network. The Business Unit and Center were also described as the route through which HCLTech would build agentic solutions on Claude for its clients.